Two labels stand in for missing data when Claude prepares an advisor's brief on alternative investments: "not available" and "— pending [source]". A guess is never an acceptable substitute. The aim is that no commitment amount, net asset value (NAV), capital call or distribution history, fund name, or performance metric in the brief is made up. This no-fabrication instruction is one of the Important Notes in alts-brief, a skill in Anthropic's Claude for Financial Advisors plugin.